**Does order matter for what's left once the MCP tunnel setup component succeeds? I was going to write the proxy config, then export my variables.**

Order matters for one variable. In the programmatic-access Docker Compose install of MCP tunnels on Claude Platform (research preview), `config/mcp-proxy.yaml` is written with `${TUNNEL_DOMAIN}` substituted in, so the domain has to be exported first. After the config, export the token and start the stack:

```bash
export TUNNEL_DOMAIN=$(sudo cat data/tunnel-domain)

cat > config/mcp-proxy.yaml <<EOF
listen_addr: ":8080"
log_level: info
shutdown_timeout: 30s
tunnel_domain: ${TUNNEL_DOMAIN}
tls:
  cert_file: /data/tls.crt
  key_file: /data/tls.key
routes:
  echo: http://hello-mcp:9000
EOF

export TUNNEL_TOKEN=$(sudo cat data/tunnel-token)
docker compose up -d
```

Run these from `mcp-tunnel/`. The `echo` route targets the sample MCP server, so swap in your own routes as needed.